A beekeeping-supply shop's chat assistant runs on `claude-opus-4-8`. The only upgrade plan its new developer can find internally was written for a Claude Opus 5 service moving to Claude Fable 5.2. Is it usable?

Yes: the Claude Opus 5 migration steps apply, with `claude-opus-4-8` as the ID being replaced. The two models match where those steps matter. Both accept `thinking: {type: "disabled"}`, forced tool choice and `computer_20251124`. Both return text between tool calls as `text` blocks, are available under legacy zero data retention (Legacy ZDR), and have the same prices.

The plan is incomplete, though. Claude Opus 4.8 brings additional changes, which win wherever they differ from the Claude Opus 5 steps. For example, a request with no `thinking` field runs without thinking on Claude Opus 4.8 and with adaptive thinking on Claude Fable 5.2. Earlier models have extra steps.